People search in the built-in Microsoft 365 connector can find a coworker's contact details, following an update announced in the Claude changelog on Dec 10, 2026. The update applies to Claude Desktop on third-party (3P), the version of Claude Desktop that sends model inference through a provider the organization configures. It arrived together with support for SharePoint lists and HTML pages, OneNote, and sharing links.